Making a Claude Managed Agents (beta) agent able to hand sub-tasks to its own copies takes one extra argument at creation time. The usual fields (`name`, `description`, `model`, `system`, `tools`) stay in the Python call to `client.beta.agents.create(...)`. The added value enables subagents, lists the agent itself as the only predefined one, and switches workflows on. That argument is `multiagent`, and its type string is `multiagent_20261001`:

```python
multiagent={
    "type": "multiagent_20261001",
    "subagents": {"type": "enabled", "predefined_agents": [{"type": "self"}]},
    "workflows": {"type": "enabled"},
}
```